Composition rules, as the commerce-ui-tools skill of the commerce-builder plugin (anthropics/commerce-agents) uses the term, govern how a commerce agent assembles a reply: which component ends a turn, that text carries the reasoning, and that cards carry the data. The skill treats these rules as static prompt material. Guidance on when to use a particular component lives elsewhere: each component's when-to-use line is its tool description. The skill points to the layer table in commerce-architecture for this split.